Teams moving a fast-mode Managed Agents (beta) agent off Opus 4.7 or Opus 4.8, where the mode has been removed and asking for it returns an error, have two targets. On the Claude API, both Claude Opus 5.5 and Claude Opus 5 work. On Claude Models on Google Cloud (Anthropic managed), the choice narrows to Claude Opus 5.5. The setting that requests the mode is `speed: "fast"`, placed beside `id` in the `model` object.

```typescript
model: { id: "claude-opus-5-5", speed: "fast" }
```